# Code review: a first `evals.json` for an Agent Skill

A contributor submitted test cases for evaluating `csv-analyzer`, an Agent Skill. The draft was long, and most prompts resembled "process this data". The review comments follow.

**Location and shape.** Test cases belong in `evals/evals.json` inside the skill directory. The file needs a top-level `skill_name` and an `evals` array, and each entry carries `id`, `prompt`, `expected_output` and `files`:

```json
{
  "skill_name": "csv-analyzer",
  "evals": [
    {
      "id": 1,
      "prompt": "I have a CSV of monthly sales data in data/sales_2025.csv. Can you find the top 3 months by revenue and make a bar chart?",
      "expected_output": "A bar chart image showing the top 3 months by revenue, with labeled axes and values.",
      "files": ["evals/files/sales_2025.csv"]
    }
  ]
}
```

**Size.** Please cut the list to 2-3 cases. No results exist yet, so a large set is an over-investment. More cases can be added after the first round.

**Realism.** "Process this data" is too vague to test anything useful. Real users mention file paths, column names and personal context, as the prompt above does with `data/sales_2025.csv`.

**Variety.** The drafts all sound alike. Change the phrasing, the amount of detail and the formality from one prompt to the next. One can be casual, like "hey can you clean up this csv", and another exact, like "Parse the CSV at data/input.csv, drop rows where column B is null, and write the result to data/output.csv".

**Edge cases.** Nothing here probes a boundary condition, and the set needs at least one prompt that does. A malformed input qualifies, as does an unusual request or a situation in which the skill's instructions might be ambiguous.